The Access Transparency transparency log (beta) is served by six read-only Compliance API endpoints under `https://api.anthropic.com/v1/compliance/transparency_log/`. A checkpoint is the signed statement that commits to the log's contents.

| Endpoint | Response |
| --- | --- |
| `GET /checkpoint` | Latest signed checkpoint |
| `GET /keys` | Verifier key set |
| `GET /inclusion` | Inclusion proof for a single event |
| `GET /consistency` | Consistency proof from your held checkpoint to the latest |
| `GET /tile/{level}/{index}` | Merkle hash tile |
| `GET /tile/entries/{index}` | Entry bundle of leaf bytes |